**Q: Setting up Claude's PR reviews and one of our repos isn't in the list. Also, what access does the GitHub app ask for?**

The Claude GitHub App, which you install to your GitHub organization while setting up Code Review for Claude Code, requests read and write permissions for contents, issues, and pull requests. As for the missing repository, confirm that you gave the Claude GitHub App access to it during installation. This setup for github.com repositories is done by an Owner or Primary Owner of a Team or Enterprise plan who can install GitHub Apps, and it isn't available to organizations with zero data retention enabled.